**Q: If I set `effortLevel` in Claude Code, does that force every model to use that level?**

No, it acts as a default. `effortLevel` sets the effort level for models that have no saved level of their own, so it isn't aimed at a model for which a level is already saved. If what you want is an upper limit, the separate `maxEffortLevel` setting caps the effort level for every model or per model, on every provider.

`effortLevel` has the scope `Any file`, which means you can put it in `~/.claude/settings.json`, `.claude/settings.json`, `.claude/settings.local.json`, or the managed settings your organization deploys.